**If Claude has already checked that a calendar slot is open, does it still need to worry about time zones in the Small Business plugin?**

Both checks apply. In the chain-seams guide of Anthropic's Small Business plugin, verifying that a slot is free sits on top of the time-zone rule and does not replace it. The order is fixed too. Claude first resolves the hour using the offset in the timestamp, such as -04:00, which the guide says to trust over the wall-clock digits or a contradicting `timeZone` label. Then it verifies that the slot is genuinely free by reading the actual events for that day. In the guide's example, an 11:00 stored at -04:00 is 08:00 for a business in Portland.